**Say a job on Claude Fable 5.2 uses 2 million input tokens and half a million output tokens. What's the bill, and can I get it lower?**

At base prices it comes to $36. Claude Fable 5.2 charges $8 per million tokens (MTok) of input and $40 per million tokens of output, so the input costs 2 × $8 = $16 and the output costs 0.5 × $40 = $20.

Sending the same work through the Batch API halves the total to $18. The batch discount is 50%, and it covers input and output alike, which works out to $4 / MTok in and $20 / MTok out. An output token costs five times as much as an input token either way.